**`manifest.json.sig`**

`manifest.json.sig` is the detached signature for a Claude Code release's `manifest.json`, the file that lists checksums for the platform binaries. Both sit under `https://downloads.claude.ai/claude-code-releases/<VERSION>/`, and signatures exist for releases from `2.1.89` onward. With Anthropic's release signing key already imported into `gpg`, set `VERSION` to the release, download both files and verify:

```bash
REPO=https://downloads.claude.ai/claude-code-releases
VERSION=2.1.89
curl -fsSLO "$REPO/$VERSION/manifest.json"
curl -fsSLO "$REPO/$VERSION/manifest.json.sig"
gpg --with-fingerprint --verify manifest.json.sig manifest.json
```